**Q: Claude Code on Bedrock says "The provided model identifier is invalid". I figured my AWS credentials expired. Is that it?**

This message is about the model ID. It's a 400 error meaning that Amazon Bedrock doesn't recognize the model ID Claude Code sent in your region. The rejected ID appears in parentheses near the start of the message:

```text
API Error (us.anthropic.claude-sonnet-4-6): 400 The provided model identifier is invalid. Try /model to switch to us.anthropic.claude-sonnet-4-5-20250929-v1:0.
```

Here the unrecognized ID is `us.anthropic.claude-sonnet-4-6`, and the error suggests an alternative to select with `/model`. To see the IDs your region does offer, run `aws bedrock list-inference-profiles --region your-region` and switch to one from that list.